**Q: I administer Claude Code for our org. We set `allowManagedHooksOnly` and also force-enable a plugin through managed settings. Will that plugin's hooks run?**

Yes, as of the change in Claude Code 2.1.101 (April 10, 2026). That release improved plugin hooks so that hooks from plugins force-enabled by managed settings ran when `allowManagedHooksOnly` was set.

The condition is how the plugin is enabled: the change covered plugins that managed settings force-enable, which is your case. If hooks from such a plugin aren't running on someone's machine, have them run `claude --version` to see whether their installation is older than 2.1.101.